# Troubleshooting the Seats page in Claude for government

Tenant administrators use the **Seats** page of the tenant admin portal to split a billing account's pool of seats among organizations. Each seat belongs to a seat tier, and allocations are entered per tier. The two rejections below are examples of why a save is refused, and other cases are possible.

**Symptom: an increase is rejected.**
Add up what all of the billing account's organizations would hold on that tier after the change. If the total is more than the pool has for the tier, the save fails. Free up seats by lowering the allocation of another organization on the same account. If the pool itself is too small, or lacks a tier that you need, contact Anthropic to have seats or a new tier added.

**Symptom: a reduction is rejected.**
Compare the new number with the number of people already seated on that tier in that organization. An allocation can't drop below that headcount. If 25 people are seated on a tier, for example, 20 is refused. Ask the organization's owners to unassign people from the tier, and reduce the allocation after they have done so.

**Symptom: there are no number fields to edit.**
Look for the words **Managed by** followed by an organization's name where the fields would normally be. That label means the Primary Owners of the named organization manage the seats of this billing account, so they are the people to ask about a change.